A furniture retailer's Rust pipeline sends product specs to Claude in bulk to get marketing copy back. A handful of entries fail, and the log says only "failed". The developer wants it to record what sort of error each one hit.

The pipeline uses the Message Batches API, where a request that errors shows up in the results as `MessageBatchResult::Errored(result)`, with the error in `result.error`. In the Claude API Rust SDK, he gets the error kind by converting that error to an `anthropic::ErrorEvent` and calling `.kind()`:

```rust
let mut results = client.messages().batches().results(&batch.id).await?;
while let Some(line) = results.try_next().await? {
    let id = line.custom_id;
    if let MessageBatchResult::Errored(result) = line.result {
        eprintln!("[{id}] {:?}", anthropic::ErrorEvent::from(&result.error).kind());
    }
}
```

The conversion takes a reference, `&result.error`, and the kind is printed with `{:?}`. Logging it next to `custom_id`, the label he set on each request, shows which product hit which error.